**Status callbacks of `IMeetingBOControllerEvent`**

`IMeetingBOControllerEvent` in the Zoom Windows Meeting SDK reports breakout room (BO) status through four callbacks, shown in the partner-built Zoom plugin's example in Anthropic's knowledge-work-plugins repository:

- `onNewBroadcastMessageReceived(const zchar_t* strMsg, unsigned int nSenderID)` delivers broadcast messages.
- `onBOStopCountDown(unsigned int nSeconds)` gives the seconds until rooms close.
- `onHostInviteReturnToMainSession(const zchar_t* strName, IReturnToMainSessionHandler* pHandler)` fires when the host invites the user back to the main session.
- `onBOStatusChanged(BO_STATUS eStatus)` reports status changes.